A promoter running small nights in an up-and-coming scene doubts that a national industry study would have room for people like her. For the "State of Electronic Music" report, Audience Strategies widened the range of contributors with Claude's help. Rufy Ghazi, the company's Music Research Lead and a DJ with a decade of industry experience, said in Anthropic's case study: "We interviewed about 25 people, and extracting the right insights from all those transcripts simply wasn't possible without Claude." The case study explains the mechanism as one of volume. Because Claude could process and synthesize hundreds of thousands of words, the team was able to include more diverse voices than ever, particularly from underrepresented communities and emerging scenes.